**Tier 1 to Tier 4 on the Claude API**

Tier 1, Tier 2, Tier 3 and Tier 4 are usage tiers for Claude API organizations, the levels that govern an organization's rate limit and monthly spend limit. Movement from Tier 1 up to Tier 4 is automatic. As an organization uses the API and reaches certain thresholds, its tier increases. The Rate limits page in the Claude docs gives more information on this subject.